**I maintain anthropic-sdk-python and have a `PYPI_TOKEN` exported locally. I can just run `bin/publish-pypi` from my laptop to cut a release, can't I?**

No. CONTRIBUTING.md for anthropics/anthropic-sdk-python says not to publish from your own machine: `bin/publish-pypi` is only for the repository's GitHub publishing workflow, even with a `PYPI_TOKEN` set in the environment. Changes made through the automated release PR pipeline should publish to PyPI automatically. If your changes didn't go through that pipeline, you can release manually with the `Publish PyPI` GitHub action (publish-pypi.yml), which requires an organization or repository secret to be set up.